**Q: I'm writing a piece that mentions Anthropic's EU audience, and the statement I found covers a period ending in October 2025. Was that a one-off, or should I expect newer information?**

Expect newer information. Anthropic continues to monitor the number of average monthly active recipients of its services in the EU, and it will publish updated information at least every 6 months.

The statement you found covered the six-month period ending 31 October 2025, for which Anthropic concluded that the average fell well below the 45 million threshold in Article 33(1) of the DSA. Cite it with that period attached. Note the wording "at least every 6 months": six months is the longest interval Anthropic commits to between updates, and it isn't a fixed publication date.